**Q: My Zoom RTMS client seems to ignore the video settings I give it. I set audio first and then video, but surely the order of two setters doesn't matter?**

The order does matter. The RTMS SDK quickstart in the partner-built Zoom plugin lists "Video params ignored" as a common issue with the `@zoom/rtms` client, and its fix is to call `setVideoParams` before `setAudioParams`. Swap your two calls so that video comes first, then audio, then the join:

```javascript
client.setVideoParams({
  contentType: 3,    // RAW_VIDEO
  codec: 7,          // H.264
  resolution: 2,     // HD (720p)
  fps: 25,
  dataOpt: 3         // Single active speaker
});

client.setAudioParams({
  contentType: 2,    // RAW_AUDIO
  codec: 4,          // OPUS (default)
  sampleRate: 3,     // 48kHz
  channel: 2,        // Stereo (only with OPUS)
  dataOpt: 2,        // AUDIO_MULTI_STREAMS (per-participant)
  duration: 20,      // 20ms chunks
  frameSize: 960     // Samples per frame
});

client.join(payload);
```

The quickstart also sets audio parameters before joining, as this sequence does.